# How to comment on a Claude Slides deck with the keyboard

Claude Slides is available on Free, Pro, Max, Ultra, Team, and Enterprise plans. On Enterprise plans it turns on by default on October 15, 2026, and owners can enable it earlier. These steps assume the deck is open in the artifact panel beside your conversation. Focus means the place your next key press goes. Mac keys come first, with Windows keys in parentheses.

1. Find "Comment" in the panel's header. From inside the deck, press Escape until focus lands on the artifact panel, then press Tab until you reach the button. It is an icon, and its label counts any open comments, for example "3 open comments."
2. Press Return or Space (Enter or Space). Comment mode starts, which means the next thing you choose receives a comment. Focus moves into the deck, and the button is renamed "Done commenting."
3. Press Tab to pick a target. The order is the slide first, then each object on it.
4. Press Return (Enter) to open the "Add a comment" box, which takes focus, and type.
5. Check the "Send to Claude" checkbox, which sits before the send button. It decides whether Claude also receives the comment as a request.
6. Post with Return or Cmd+Return (Enter or Ctrl+Enter). The new comment opens with focus in its reply field.
7. Press Escape to close the box, then Escape again to end comment mode. Focus goes back to "Comment." To close the panel from that button, press Tab until you reach "Close."

The steps are the same in a Claude Design design, except that Tab in step 3 visits each artboard. People with view-only access can't add comments.